Jonas, an event planner on a paid Claude plan, asks, "What did we discuss about the venue budget?" Claude pulls in figures from an earlier conversation, and Jonas wants to confirm where they came from. He also suspects that one old chat holds numbers he has since abandoned.

Past chat search, available on Pro, Max, Ultra, Team and Enterprise plans on the web, Claude Desktop and Claude Mobile apps, handles both needs. When Claude references previous conversations through search, it shows citations that link back to the original chats. Jonas can follow a citation and read the figures in their first context.

Along with the citations, he gets the option to delete specific conversations, which lets him remove the chat with the outdated budget.